**Rate protection for meeting creation**

To pace high-volume meeting creation, the Zoom plugin's distributed meeting fallback architecture reference makes each job spend one token from a bucket before proceeding. The bucket begins at full capacity and regains tokens in proportion to the time that has passed, up to its limit:

```ts
this.tokens = Math.min(this.capacity, this.tokens + elapsedSec * this.refillPerSec);
```

With fewer than one token present, the caller waits 100 ms and tries again; with one or more, a token is removed and the call returns. That waiting happens in `take()`, a method of `TokenBucket(capacity, refillPerSec)`.